Clicking through a chat app after every rebuild has become tedious for a QA engineer who would prefer to reach the team's weather tool server from Java code. A manually created `McpClient`, the Java client for the Model Context Protocol (MCP), can connect to a STDIO server such as the Spring AI Java weather server, which uses protocol version 2025-11-25:

```java
var stdioParams = ServerParameters.builder("java")
  .args("-Dspring.ai.mcp.server.stdio=true", "-jar", "/ABSOLUTE/PATH/TO/PARENT/FOLDER/mcp-weather-stdio-server-0.0.1-SNAPSHOT.jar")
  .build();

var stdioTransport = new StdioClientTransport(stdioParams, McpJsonDefaults.getMapper());

var mcpClient = McpClient.sync(stdioTransport).build();

mcpClient.initialize();
```

`ServerParameters` holds the `java` command and its arguments, including the absolute JAR path. `StdioClientTransport` receives those parameters along with the mapper from `McpJsonDefaults.getMapper()`. `McpClient.sync(...)` builds a synchronous client on that transport, and `initialize()` is called before any tools are listed or called.